Priya had just joined a platform team and was browsing Anthropic's oncall-kit repository on GitHub, a reference kit for putting Claude in a team's incident channel. She opened a file describing a deploy problem dated 2026-07-05 and wondered whether she was reading about an outage that really happened.

It did not happen. The file, `test-fixtures/corpus/threads/INC-2042.md`, is a test fixture, meaning made-up sample data, and its heading says so: "INC-2042 — 2026-07-05 (FICTIONAL — test fixture)".

The short thread imitates an incident channel from start to finish. An `alerts-bot` post reports `deploy-lag` firing. A responder named Kai Chen then looks at error rate by release tag, diffs the release against the previous one and checks canary results. Kai gives the root cause as "deploy lag: migration contention", the fix as "reordered", and resolves at +27m with metrics back to baseline. Priya should treat none of it as a real incident record.